**How do I submit connectors for the sign-up review, and how many at once?**

I usually work in a project workspace in the Claude Console, if that matters.

**Answer:** It matters. Switch to your organization's default workspace first, because a request sent from any other workspace fails. Then open the **Settings** tab of the OAuth app that your live server uses and click **Submit for review** under **Connectors**. The **Submit connectors for review** dialog box opens. Select up to 10 connectors, choosing ones whose servers use this app's client ID, and click **Submit for review** there. This asks Anthropic to review the connectors before it turns on the **Continue with Claude** dialog box, part of the signing in with Claude beta.